**`start-trusted-access-program-project-application` and its token**

`aws bedrock start-trusted-access-program-project-application` gives an Enterprise Frontier Safeguards (EFS) platform a new application token for one Amazon Bedrock project. It takes the program identifier `anthropic-efs` and the project's ID:

```bash
aws bedrock start-trusted-access-program-project-application \
  --program-identifier anthropic-efs \
  --project-identifier "$PROJECT_ID" \
  --region us-east-1
```

The response contains `applicationToken`, which lasts about an hour. The platform needs it to link the project to the user profile that identifies the end customer to Anthropic.